**`DANGEROUSLY_BIND_ALL_INTERFACES`**

`DANGEROUSLY_BIND_ALL_INTERFACES` is the opt-in that lets the MCP Inspector (v2) backend listen on every network interface:

```
DANGEROUSLY_BIND_ALL_INTERFACES=true
```

Without it, binding `0.0.0.0`, `::` or an equivalent spelling is refused. The default bind address is `127.0.0.1`. One specific address can be bound with no opt-in, because that is a single deliberate exposure instead of all interfaces at once.